**Three refusals while adding ports to a shipping monitor**

A freight news monitor creates one agent per harbor, each with local trade sites, a country and a time zone. Three harbors fail although the developer's own hostname checks pass.

Besides format rules, the Claude Managed Agents API rejects three web tool settings that depend on the search and fetch providers:

- **A domain in `allowed_domains` that Anthropic's crawler is not allowed to access.** Remove it from the list.
- **A `user_location.country` that the search provider does not support.** The message ends in `user_location.country: not a country the search provider supports`.
- **A `user_location.timezone` that is not a valid IANA time zone name.** Replace a label like `Pacific Time` with `America/Los_Angeles`.

`user_location` is the `web_search` setting that localizes results. These checks run on agent create and update, and on session create or update when `tools` is supplied.